**How to Configure Templates, Tracking Fields and TSP Settings with the Zoom Meetings API**

These steps use paths from the Meetings API reference in the Zoom plugin for Claude (`anthropics/knowledge-work-plugins`). Prefix each path with `https://api.zoom.us/v2`. The names in parentheses are operation IDs, which identify each operation. The three tasks are independent.

**Turn a meeting into a template**

1. See which templates the user has with `GET /users/{userId}/meeting_templates` (`listMeetingTemplates`).
2. Send `POST` to the same path (`meetingTemplateCreate`). The new meeting template is created from an existing meeting.

Those are the only two operations in the Templates tag.

**Maintain tracking fields**

1. List the current fields with `GET /tracking_fields` (`trackingfieldList`).
2. Create a field with `POST /tracking_fields` (`trackingfieldCreate`).
3. Work on one field at `/tracking_fields/{fieldId}`: read it with `GET` (`trackingfieldGet`), change it with `PATCH` (`trackingfieldUpdate`), or remove it with `DELETE` (`trackingfieldDelete`).

Together these make up the five operations of the Tracking Field tag.

**Adjust TSP information**

The TSP tag has eight operations, and three of them matter here:

```
GET /tsp
PATCH /tsp
PATCH /users/{userId}/tsp/settings
```

1. Read the account's TSP information with the first call (`tsp`).
2. Update that account-level information with the second (`tspUpdate`).
3. Set the global dial-in URL for a TSP user with the third (`tspUrlUpdate`). This path is tied to a user ID, unlike the two account-level calls.

Scope names are defined per operation and are frequently granular, so confirm them on the Zoom API Hub operation page first.